**Billing a profile linked to your own organization**

If Anthropic has limited your organization to billing customers, every model request must be charged to a linked user profile, the record that represents a customer in Linked billing (Claude Platform OAuth, beta). That profile may be linked to the same organization that owns the app, but only under one app status. Otherwise, Claude API requests billed to it come back with `linked_billing_required`. The status that permits it is **Testing**.